With an agent already created for Claude Managed Agents (beta), a Java developer calling `client.beta().sessions().create` has a choice about how to identify it. Passing the ID is one option, written `.agent(agent.id())` when `agent` is the object returned at creation. Building a typed object is the other, using this import from the Anthropic Java SDK:

```java
import com.anthropic.models.beta.sessions.BetaManagedAgentsAgentParams;
```

That typed alternative follows the builder pattern and has the shape `BetaManagedAgentsAgentParams.builder()...build()`.